`latency-optimize` can pass work to other workflows in the claude-api skill. One is its sibling for spend, `cost-optimize`. Apart from that, it has four handover targets:

- `build-eval`
- `prompt-audit`
- `hillclimb`
- `preserved-thinking-migration`

The latency workflow itself cuts time per completed task in a Claude application. When the user agrees to a sibling guide, the agreement starts that guide and nothing more, so its sign-offs and any billed runs are approved separately.